# Lab exercise: predict what a Python browser-and-desktop agent does

Read this program, which uses the Anthropic Python SDK's beta browser and computer toolsets with Claude Opus 5.6, then answer three questions.

```python
with (
    MyBrowser(backend, url_policy=url_policy) as browser,
    MyDesktop(display, confirm=confirm) as desktop,
):
    runner = client.beta.messages.tool_runner(
        model="claude-opus-5-6",
        max_tokens=1024,
        tools=[browser, desktop],
        messages=[
            {"role": "user", "content": "Look up the heading on example.com and paste it into the editor."}
        ],
        stream=True,
        run_tools_eagerly=True,
    )
    for stream in runner:
        print(stream.get_final_message())
```

**Question 1. Where do `MyBrowser`, `MyDesktop` and `url_policy` come from?**
You provide them. The toolsets bundle no driver, no URL policy, no browser and no desktop. The two classes here are drivers that operate `backend` and `display`, and you either implement them or start from a partner integration. `confirm` is also yours: a callable that approves or refuses each desktop call.

**Question 2. Must the response finish before the first tool call runs?**
No. The runner combines `stream=True` with `run_tools_eagerly=True`, which allows a call to start before the response ends. The loop then prints each stream's finished message through `get_final_message()`.

**Question 3. A turn contains a desktop click, a browser call and a second desktop call. The click fails. Which calls are skipped?**
Only the second desktop call. The tool runner, the SDK helper that manages the loop, drops later calls in that turn only when they target the toolset that failed. The browser call is unaffected by the desktop failure.